Tomás is a consultant packaging his deployment know-how into a Claude Code plugin. He has long guides, sample files and a checking script, and he wants one main document to point to all of them.

The example Kubernetes Operations skill shows a layout for this. It belongs to the enterprise-devops sample in the plugin-dev advanced plugin example, in anthropics/claude-plugins-official. Its `SKILL.md` sends readers to bundled references for depth: `references/deployment-patterns.md`, `references/troubleshooting.md` and `references/security.md`. For copy-paste manifests it lists `examples/basic-deployment.yaml`, `examples/stateful-set.yaml` and `examples/ingress-config.yaml`.

To validate a manifest, the skill calls its own script through `${CLAUDE_PLUGIN_ROOT}`, the variable used for portable path references in Claude Code plugins:

```bash
bash ${CLAUDE_PLUGIN_ROOT}/skills/kubernetes-ops/scripts/validate-manifest.sh deployment.yaml
```

Tomás can sort his material the same way, with guides under `references/`, samples under `examples/` and the checker under `scripts/`.